A support engineer has the id of a file Claude created in a chat and wants a quick look at its details from a terminal, without writing a program.

One curl command to the Claude Compliance API does it. The endpoint "Get Claude-generated file metadata" describes a file the assistant created via tool use. She sets `CLAUDE_GEN_FILE_ID` to the generated-file id and `ANTHROPIC_COMPLIANCE_API_KEY` to the compliance API key, then runs:

```bash
curl https://api.anthropic.com/v1/compliance/apps/chats/generated-files/$CLAUDE_GEN_FILE_ID \
    -H 'anthropic-version: 2026-10-21' \
    -H "Authorization: Bearer $ANTHROPIC_COMPLIANCE_API_KEY"
```

The key travels as a Bearer token in the `Authorization` header, next to the `anthropic-version` header. A 200 response is JSON with `id`, `claude_chat_id`, `created_at`, `filename`, `md5`, `mime_type` and `size_bytes`. The file's bytes come from the sibling `/content` endpoint.